**Keep the summary request matched to its conversation**

To save effort, Kwame pointed the summary call of his research assistant at a different model with a shorter system prompt. The conversation itself has a large cached prefix, meaning the opening part of the prompt that prompt caching stores so it isn't reprocessed.

For on-demand compaction on the Claude API (beta `compact-2026-09-04`), where a separate request condenses the history, that request should match the conversation in five things: model, system prompt, thinking, effort, and `cache_control`. Matching lets it read the conversation's cached prefix. A simple way in the Python SDK is one function that builds both kinds of request, with `BASE_KWARGS` holding model, thinking, and effort:

```python
def session_request(system, messages, **more):
    return BASE_KWARGS | {"max_tokens": MAX_TOKENS, "system": system, "messages": messages,
                          "cache_control": {"type": "ephemeral"}, **more}

request = session_request(system, history, betas=["compact-2026-09-04"],
                          compaction={"type": "summarize"})
summary = client.beta.messages.create(**request)
```